Connecting a Claude Managed Agents agent to the GitHub MCP server at `https://api.githubcopilot.com/mcp/` involves two matching pieces when the agent is created in Ruby. One piece describes the server by URL and gives it a name. The other adds that server's toolset to the agent's tools by citing the same name. In the Ruby SDK's `client.beta.agents.create`, the first goes in `mcp_servers`, and the second is a `tools` entry of type `mcp_toolset` with `mcp_server_name`.

```ruby
client.beta.agents.create(
  name: "GitHub Assistant",
  model: :"claude-opus-5-6",
  mcp_servers: [{type: "url", name: "github", url: "https://api.githubcopilot.com/mcp/"}],
  tools: [{type: "mcp_toolset", mcp_server_name: "github"}]
)
```